**Is connected business data used to train Claude?**

Books, invoices and customer records that Claude reads while doing a company's work with the Small Business plugin are not used by Anthropic to train Claude. An owner who wants the complete policy behind that commitment can read it in the Anthropic Trust Center. The plugin, a bundle of skills and connectors, is open to Pro, Max, Ultra, Team and Enterprise plans.